`failed`, as the `result` of a `span.outcome_evaluation_end` event in Claude Managed Agents (beta), means that the rubric fundamentally doesn't match the task. One example is a `user.define_outcome` event whose `description` and `rubric` contradict each other. The session goes `idle` after this result, unlike `needs_revision`, which sends the agent into another iteration.